After switching his bike repair shop from QuickBooks to Xero, Tom looks for the pile of unsorted expenses he used to clear each month and finds none. That does not mean nothing is left to do. Xero requires an account code when a bank line is reconciled, so the QuickBooks categories "Uncategorized Expense" and "Ask My Accountant" do not arise there.

The month-end-prep skill in Anthropic's Small Business plugin uses an equivalent "needs attention" signal for Xero: bank lines still unreconciled at month end. These represent money that moved but has not been matched to a bill, an invoice, or a spend/receive transaction. Claude counts and lists those lines so Tom can reconcile them in Xero before the close advances.